**Where do the numbers come from? Tokens, costs and limits on Claude Platform**

An engineer preparing a capacity review for a Claude API application may want several figures, and Claude Platform documents each of them in a different place.

*Tokens as traces count them.* OpenTelemetry tracing on Claude Platform has its own token counting rules. They are set out in the overview at `https://platform.claude.com/docs/en/manage-claude/opentelemetry.md`, which also describes the content modes and their limits, shows example traces, and compares the coverage of SDK tracing with that of API tracing. Read those rules before adding up token figures taken from traces.

*The attributes on a given span.* A query over traces needs exact span and attribute names. The span reference at `https://platform.claude.com/docs/en/api/opentelemetry/spans.md` lists span names, shows each span's parents and children, and gives its attributes.

*Usage and cost reports.* The `usage_report` and `cost_report` endpoints make up the Usage & Cost Reports. Two cautions apply. They are marked legacy, and they are curl-only, since the SDKs do not include them. Availability is worth checking as well: `https://platform.claude.com/docs/en/manage-claude/usage-cost-api.md` says which platforms offer the reports.

*Rate limits.* The Rate Limits API has report endpoints for the limits of an organization and for those of its workspaces, and the endpoints accept filters. Both the endpoints and the filters are described at `https://platform.claude.com/docs/en/manage-claude/rate-limits-api.md`.

| Question in the review | Place to look |
| --- | --- |
| How are tokens counted in traces? | OpenTelemetry overview |
| Which attributes does this span carry? | Span reference |
| What do the legacy reports show? | `usage_report` and `cost_report`, called with curl |
| What limit applies to this workspace? | Rate Limits API |